**We push our plugin to engineers' laptops with `managed-settings.json`. What makes Claude Code pick up new releases? I assumed the Re-sync button on claude.ai handled it.**

**Re-sync** belongs to the other rollout route, organization settings on claude.ai, which puts plugins on members' accounts. Your Team or Enterprise organization is using Claude Code managed settings, where `extraKnownMarketplaces` registers the marketplace (the repository listing your plugin) and `enabledPlugins` installs from it. On that route the control is auto-update. When it's on for the marketplace, Claude Code refreshes the marketplace and updates the plugins installed from it. So push your release, and make sure auto-update is turned on for that marketplace across your fleet. Also raise `version` in `plugin.json` with each release if the file sets it.